**Claude is already off, yet destroying my Claude Tag channel gives a bare `400` with no error code. What else can I toggle?**

Toggling `enabled` won't solve this one. A `400` without a code on removal is what the Claude Tag API returns when the channel has a setting that stops the API from removing it. It differs from `slack_channel_enabled`, the code for a channel where Claude is still on.

The removal has to happen outside Terraform. Stop managing the `anthropic_beta_claude_tag_slack_channel` resource, with a `removed` block or `terraform state rm`, and ask an organization owner to remove the channel in claude.ai. The Claude Tag API is in beta and serves Claude Enterprise organizations only.